**Comparison: known PD-L1 binders that the Binder Gauntlet screen found and missed**

The back-test of Binder Gauntlet, a binder-design skill in Anthropic's anthropics/life-sciences repository, scored known PD-L1 binders of several formats. One was KN035, a single-domain antibody that is the PD-L1-binding domain of envafolimab. Four were antibody variable regions (Fv) taken from PD-L1 co-crystal entries. Two were de novo binders, DBL1_03 and DBL2_02, published by Gainza et al. in *Nature* in 2023.

The table gives the "all three" score, the mean ipSAE interface confidence of fast ESMFold2, full ESMFold2 and Protenix. Fv rows list heavy–linker–light first and light–linker–heavy second.

| Binder | PDB entry | All three |
|---|---|---|
| Avelumab Fv | 5GRJ | 0.83, 0.82 |
| DBL2_02 | 7XAD | 0.81 |
| BMS-936559 Fv | 5GGT | 0.64, 0.68 |
| DBL1_03 | 7XYQ | 0.34 |
| KN035 | 5JDS | 0.10 |
| Durvalumab Fv | 5X8M | 0.08, 0.01 |
| Atezolizumab Fv | 5X8L | 0.05, 0.07 |

Avelumab, DBL2_02 and BMS-936559 scored well. KN035, atezolizumab and durvalumab scored near zero despite being known binders. DBL1_03 fell between the two groups because the programs disagreed: 0.02 on fast ESMFold2, 0.66 on full ESMFold2 and 0.33 on Protenix.

The paired Fv values exist because the screen takes one chain per binder. Heavy and light variable domains were joined by a (Gly₄Ser)₃ linker, once in each order. A pair counts as one antibody, since the two orientations are not independent observations. The constructs were made for this back-test and are not marketed formats, and no linker is resolved in any of the deposited structures.